**Question:** Our provider is Claude Models on Google Cloud (Anthropic managed), and we widened the OAuth scopes a while ago. Does that matter for running Code on a remote server?

**Answer:** It does. For SSH remote sessions in Claude Desktop on third-party (3P), this provider works on a remote host with a credential helper, or with in-app Google sign-in when **Google OAuth scopes** is empty or no wider than the default. With wider scopes, a credentials file, or gcloud sign-in, you need a Linux or macOS host and a sign-in on that host; a Windows host refuses all three. A credentials file must also be below the user's home directory on the device. Before Claude Desktop 20.12914.0, in-app Google sign-in is refused and these Google sign-ins on the host don't work.